A holding company runs a parent Claude organization with several subsidiaries linked under it. Ingrid, in central IT, wants to see the Plugin collections of the bakery subsidiary using the one key she already holds.

List Plugin Marketplaces (`GET /v1/organizations/plugin_marketplaces`) supports this through the `organization_id` query parameter. It works for a `read:org_audit` or `read:compliance_org_data` key created for all of a parent organization's linked organizations; the latter scope requires the Compliance API to be enabled. Ingrid gives the child's UUID or its `org_`-prefixed ID, and that child is read instead of the key's own organization.

```bash
curl "https://api.anthropic.com/v1/organizations/plugin_marketplaces?organization_id=$CHILD_ORG_ID" \
    -H 'anthropic-version: 2026-10-21' \
    -H "Authorization: Bearer $ANTHROPIC_API_KEY"
```

A value in neither form returns a 400. A 404 comes back for an organization that is not a child of the key's parent, or where the Plugins API (Claude Enterprise only, not with HIPAA readiness enabled) is unavailable.